**Briefing for Supervising Attorneys: Markings on an AI-Assisted Intake Summary**

Students using the client-intake skill from Anthropic's claude-for-legal legal-clinic plugin will hand you summaries carrying several standard markings. This briefing explains them.

**Draft status and privilege.** Each summary opens with "[AI-ASSISTED DRAFT — requires student analysis and attorney review]". A notice beneath it explains that the summary derives from client communications that may be privileged, confidential, or both, and takes on their privilege status. Circulating it beyond the privilege circle, including outside the clinic, can waive privilege. Students are told to keep it in the clinic's privileged file store, mark it appropriately, and decide on distribution with you.

**Citation provenance.** Under Legal issues identified and Jurisdictional notes, every statute, ordinance, regulation, rule, or case citation must carry a tag showing where it came from:

- `[user provided]` means the supervisor uploaded the text.
- `[statute / regulator site]` means Claude fetched it from an official site during that session.
- A research-connector tag such as `[CourtListener]` means it came from a tool result in the conversation.
- `[model knowledge — verify]` covers everything else and is the default.

When you cannot verify a cite against a connector, the tag tells you what to check first.

**Missing connectors.** If no research connector was reachable in the session, the skill directs Claude to say so in the Sources line of the reviewer note. No standalone banner will appear, so that line is where to look.

**Supervision flags.** These fire only if your clinic's CLAUDE.md configuration enables a formal queue or configurable flags and the intake contains a trigger, for instance a deadline, a domestic violence indicator, or immigration status at issue. The summary lists which flags fired and why, and under a formal queue it reads "QUEUED for [professor]."